**Check results, send the token, check again**

A single follow-up isn't always enough to finish a long turn, because the resumed request may pause too. The working pattern is a cycle: wait for the batch to end, look in its results for a paused request, put that request's token into a later batch, and inspect the new results the same way. The cycle stops when Claude's turn ends. Batches themselves never pause during this, only individual requests do. This is how Resumable Messages (beta) operates in the Claude Message Batches API.